Self-preference, as described in the audit checklist of the eval-audit-and-sweep skill in Anthropic's cwc-workshops GitHub repository, is the tendency of an LLM judge (a model that grades eval outputs) to prefer outputs resembling what it would have written. The check has Claude find out whether the judge comes from the same model family as any model under test. Two mitigations are given: a judge from a different provider, or a jury of judges from different families deciding by majority vote.